**Q: If the Models API marks web search or code execution as supported for a Claude model, can I pick any version of the tool?**

Not safely. Under the `server_tools` capability there are two per-tool flags, `server_tools.web_search.supported` and `server_tools.code_execution.supported`. Either one reads `true` as long as the model accepts at least one version of that tool, so the particular version you chose may not be among the accepted ones.

Versions aren't the only gap. Your organization's settings can make a request fail even though the model supports the tool. An administrator can disable web search, for example, and requests using it can then fail despite a `true` flag. When such a request errors, check both the tool version and the organization settings.